# Plan review: replacing one personal Claude account with another

Tomás, who has a Max plan, wrote out this plan and asked a colleague to check it:

> 1. Close my current Claude account.
> 2. Wait for the export that Anthropic emails at closure.
> 3. Import it into my new personal account.
> 4. Reopen my artifacts from the links in the export.

**Steps 1 and 2 are in the wrong order.** The export sent when a personal account closes may lack some newer chats or their messages. Tomás should export his data himself, using "Export data" in Settings > Privacy, before the account closes.

**Step 3 can't be done.** Exported Claude data can't be imported into another personal account, and moving data between personal accounts isn't something Anthropic supports. The export will be a downloaded copy for him to keep.

**Step 4 will fail.** Artifact links can't be opened after the account is deleted or closed. The closure export has no copies of artifacts, and any links it lists shouldn't be relied on. He needs to save the artifacts he cares about first.

**The plan also overlooks Claude Duet.** On Pro, Max, and Ultra plans, an export covers Claude Duet chats, working notes, and scheduled tasks, but not the user's files, so Tomás can't count on it for those files.

The corrected plan reads:

> 1. Save the artifacts I want to keep.
> 2. Export and download my data.
> 3. Close the account, and start the new one without an import.